**Moving text from a webpage into a desktop editor with one request**

Copying a heading from example.com into an open text editor takes two environments: a web browser and a desktop. One Claude request can cover both with the beta browser and computer toolsets in the Python or TypeScript SDK. Put the two instances side by side in the tool runner's `tools` list, as in `tools=[browser, desktop]`. You write no routing code when the tool runner drives the loop, because it dispatches each call by the call's `toolset_name` field, whose value is `browser` or `computer`.